The content endpoints of the Compliance API, chats and files included, are out of reach for one kind of organization. Access to them depends on a Compliance Access Key, and this kind of organization has no way to create that key. The limit applies to any Claude Console organization without a parent organization, known as a standalone Claude Console organization.